**Local MCP servers in Claude Desktop**

A local MCP (Model Context Protocol) server is a program that runs on the user's own computer. It supplies specific capabilities to Claude Desktop through a standardized protocol. Each server exposes tools, and Claude uses those tools to perform actions with the user's approval. The Filesystem Server is one example: its tools let Claude read, create, move, rename and search for files once the user approves each action.